The Compliance API's Download Code Artifact Content endpoint exports a Claude Sheet (`artifact_type` `claude_sheets`) as an .xlsx file inside a ZIP archive, and two rules apply to its formulas. First, a formula that an .xlsx file cannot hold is written as its result instead. Second, if the Sheet's formulas cannot be calculated in time, every formula in the file comes with `#VALUE!` in place of its result.